Halfway through debugging a payment form, Marcus notices that the project's README is badly out of date. He wants Claude to fix it, but he does not want to derail the conversation he is in, so his habit has been to jot such chores on a sticky note and forget them.

Claude Code 2.0.45, released November 18, 2025, gave him a quicker route. It made it possible to send a background task to Claude Code on the web by starting a message with `&`. Marcus types the ampersand as the first character and follows it with the request:

```
& update the README to describe the new setup steps
```

The leading `&` is what sends the message to Claude Code on the web as a background task. Running `claude --version` tells Marcus whether his install is 2.0.45 or later.